**Grouping breakdown rows without matching on labels**

Fatima's tutoring app sorts the rows of a context breakdown with a lookup table of row titles such as "Messages". She would like a sturdier way to decide what each row represents.

In the TypeScript Agent SDK, each row of the `/context` usage-by-category breakdown is an `SDKContextUsageCategory`, found in the `categories` array of `SDKContextUsage` (exported from v0.3.232):

```typescript
type SDKContextUsageCategory = {
  name: string;
  tokens: number;
  kind: "used" | "free" | "buffer" | "deferred";
};
```

The `name` field is the display name as `/context` prints it, such as `Messages`. Rows should be classified by `kind`, not by `name`, so Fatima can drop her lookup table, branch on `kind`, and use `name` only as the visible label. The `tokens` field is the row's token count, and it can be zero, so an empty row is valid data.